Being a child of the parent is not sufficient for a parent-organization key to read that organization's Access Transparency transparency log (beta, served by Anthropic's Compliance API). The child must also be enrolled. If a parent has four children and only two are enrolled, the key's access to children's logs covers those two. For each of them, the request has to state which child's signed, append-only event log is meant, and it does so by passing `organization_id`.